One in five merged pull requests was the share that Delivery Hero wanted its autonomous agent to produce in 2026. When the Claude customer story on the company was written, the agent accounted for about 9% of all pull requests, at more than 100 merged per day. Vice President of Platform Rodrigue Schäfer called the goal "a very ambitious target" and said the company was betting on improvement in large language models (LLMs), Claude especially, to help reach it. The agent in question is Herogen.